**Q: The service I need already has an API. Why wouldn't I call it directly instead of going through an MCP Server?**

You can call it directly, but the API alone doesn't give Claude tools. When you call a service's API yourself, you still have to write the tool schemas and the function implementations that let Claude use it. A Model Context Protocol (MCP) Server provides those schemas and functions already defined. With GitHub, for instance, the direct route has you authoring `get_repos` and `search_issues` on your own server, while a GitHub MCP Server arrives with its GitHub tools implemented. The difference is development time saved.